Before a Monday meeting, a logistics coordinator wants a single readable summary of a shipment table he has never opened: its size, its contents, its problems and what to look at next. The `/explore-data` skill in the data analyst plugin of Anthropic's knowledge-work-plugins repository defines that report. It is headed "Data Profile: [table_name]" and has four sections. The skill's sample uses illustrative numbers:

```
## Data Profile: [table_name]

### Overview
- Rows: 2,340,891
- Columns: 23 (8 dimensions, 6 metrics, 4 dates, 5 IDs)
- Date range: 2021-03-15 to 2024-01-22

### Column Details
[summary table]

### Data Quality Issues
[flagged issues with severity]

### Recommended Explorations
[numbered list of suggested follow-up analyses]
```

Overview gives the row count, the column count broken down by type, and the date range. Column Details is a summary table. Data Quality Issues lists flagged problems with their severity, and Recommended Explorations numbers the suggested follow-up analyses.